During in-app Entra ID sign-in, Claude Code may hand the developer a code under the message `Enter this code on the page`, to be typed on Microsoft's page in a browser. A confirmation follows. If Microsoft's token names the account, it reads `Continue as` with that account; if it doesn't, Claude Code asks `Did your browser just confirm that you approved this sign-in?` This sequence appears when the organization's **Entra ID sign-in flow** setting is either left empty or set to `device-code`.